**Q: I'm new to all this and reading through an older tutorial. I assumed Messages only reached the Python SDK in 2024, when it went generally available. Is that right?**

Not quite, because the endpoint was in the library before then. The Anthropic Python SDK (anthropic-sdk-python) added the Messages endpoint in version 0.8.0, released on 2023-12-19, and that same release brought streaming helpers along with it. The 2024 date you have in mind belongs to a different event: version 0.16.0, released on 2024-02-13, reported that Messages was generally available. So a tutorial written between those two dates could already use Messages and its streaming helpers from Python, provided it targeted 0.8.0 or a later version.